**Q: Could you give me some concrete cases of the cross-jurisdiction conflicts that the claude-for-legal AI triage skill is supposed to flag? The idea is a bit abstract to me.**

The use-case-triage skill in Anthropic's ai-governance-legal plugin offers three sample flags:

- "APPROVED under US law, but triggers EU AI Act Article 27 FRIA if EU residents are affected — confirm whether any affected individuals are in the EU."
- "Standard tier under your governance framework, but NYC LL144 requires a bias audit if used for hiring decisions affecting NYC residents."
- "Low risk under Australian AI Ethics Framework, but may be high-risk under the Colorado AI Act if Colorado residents are affected."

Each one turns on where the affected people are. Claude is told to raise such flags after checking every regime in the practice profile's `## Regulatory footprint`.